Waiting for an old management key to lapse doesn't work in a Claude Enterprise organization, because that day never arrives. If a reporting job no longer should use its current credential, give it a newly created key, verify its requests, and remove the earlier key at https://claude.ai/admin-settings/api-access, the API settings page in claude.ai. The credential that behaves this way is the Enterprise Admin API key, which doesn't expire.